So that users of Anthropic's claude-for-legal plugins answer company questions once, the answers go into a shared file, `~/.claude/plugins/config/claude-for-legal/company-profile.md`. When it is missing, Claude is told to ask the questions, write the profile from `references/company-profile-template.md`, and say: "I've saved your company profile — the other legal plugins will read it and skip these questions." When it is present, a confirmed one-line summary lets Claude go straight to the plugin-specific questions. The legal-clinic plugin performs this check in its cold-start-interview skill.